**Q: I get nervous about Claude running something that wipes my data. Does hookify have a sample rule that stops those commands outright?**

The README of Anthropic's hookify plugin includes an example rule named `block-destructive-ops` for this purpose:

```markdown
---
name: block-destructive-ops
enabled: true
event: bash
pattern: rm\s+-rf|dd\s+if=|mkfs|format
action: block
---

🛑 **Destructive operation detected!**

This command can cause data loss. Operation blocked for safety.
Please verify the exact path and use a safer approach.
```

Setting `event: bash` makes the rule watch Bash tool commands. The pattern is a Python regex whose `|` characters mean OR, so it covers `rm -rf`, `dd if=`, `mkfs` and `format`. Because of `action: block`, Claude is not allowed to execute a matching command.